**I know Messages API pricing well. How much of that knowledge transfers to Claude Managed Agents?**

Most of it. These rules work the same inside a session:

- Tokens are billed at the model's standard rates.
- Prompt caching multipliers apply identically. The cache read price depends on the model: $0.20 / MTok on Claude Opus 5.6, $0.50 / MTok on Claude Opus 5.
- Web search costs $10 USD per 1,000 searches.
- Fast mode premium pricing applies when `model.speed` is `"fast"`.
- The data residency multiplier (1.1x on tokens) applies when `model.inference_geo` is `"us"`.

The Batch API discount is the piece to unlearn: sessions are stateful and interactive, so they have no batch mode and no such discount. You also need to add session runtime, $0.08 USD per session-hour of `running` time.